Samir founded a small furniture brand and wonders whether he is absent from channels where he ought to be, and whether the accounts he linked months ago still work properly. Within the audit of the Antwork plugin for Claude, the `antwork-growth` agent handles this ground. The marketplace listing describes it as a read-only analysis agent that owns the Platform Coverage & Growth dimension. That dimension covers which platforms are connected and healthy, missing high-value channels, campaign usage and repurposing. Samir's worry about old links falls under connected and healthy platforms, and his worry about absence falls under missing high-value channels. It is one of five audit agents in the Antwork plugin, each owning one dimension.